A support tool might send a screenshot of an error dialog together with a typed question and expect a written explanation back. That pattern needs a model that accepts an image and text as input and replies in text, which matches Claude Opus 4.5. A tool that expects a picture as the reply does not match, since the output of this deprecated model is text.